A school administrator remembers that last Thursday's message roundup mentioned a bus schedule change, and she wishes she could search old roundups like ordinary files. The message sweep in Claude Cowork, a topic-grouped list of unread Slack, Teams and Gmail messages, runs almost entirely through connectors to those tools, so a working folder is optional. Without one, the sweep stays in the chat. To keep a searchable record, she gives Claude access to a notes folder in the Claude desktop app, for example Notes / Inbox-Sweeps. Each day's sweep is then saved there as a file, with a name such as `sweep-2026-04-24.md`, which she can search later.